An MCP server for a logistics company runs on several instances behind a load balancer. Uploads from Claude fail whenever the follow-up call lands on a different instance, because each one remembers pending uploads in its own memory.

In Claude's file transfers (the experimental `io.modelcontextprotocol/files` extension), the server creates a `requestState` string on the first tool call, and Claude returns it unchanged on the second. Its contents include the tool name, arguments, upload targets and user ID. There are two ways to protect them:

- Keep the contents in storage that all instances share, and use a random ID that looks them up as `requestState`.
- Put the contents in the string itself, sealed with authenticated encryption and a key that all instances hold.

With either design, any instance can check the second call. The extension may have breaking changes.